**My key has `write:rbac_groups`. That includes editing `rbac_roles`, doesn't it?**

*Both start with "rbac", so I figured I could add a permission to one of our Claude Enterprise custom roles from Python.*

The shared prefix is misleading. `write:rbac_groups` covers groups and their members only. Custom roles are read-only in the Admin API whatever scope a key has, and they are managed in claude.ai organization settings.

From code you can inspect them. With the `read:members` scope, the Python SDK lists the permissions that a role grants:

```python
client = anthropic.Anthropic()

permissions = client.beta.organization.rbac_roles.permissions.list(
    "rbac_role_01CdEfGhIjKlMnOpQrStUv", limit=20
)

for permission in permissions:
    print(permission.action)
```

Make the edit itself in organization settings on claude.ai.